An agent may need validated tool inputs and a schema-shaped answer in a single Claude API request, and that is allowed. The handler then has to inspect each content block's type: `tool_use` means that a model such as `claude-opus-5-6` called the tool first, while `text` means that it answered with the JSON. The two features being combined are strict tool use (`strict: true`) and JSON outputs (`output_config.format`), and either one also works without the other.